**Q: Cache diagnostics say `model_changed`, but I swear I sent the same model both times. What gives?**

The name is narrower than the condition. In Claude Messages API cache diagnostics, the `cache_miss_reason` with `type: "model_changed"` (the `CacheMissModelChanged` object) is returned when a request's `model` or `speed` differs from the previous request's. An identical `model` value doesn't rule it out, so compare `speed` as well. The previous request here is the one identified by `diagnostics.previous_message_id`, so make sure you are comparing against that request. The object also includes `cache_missed_input_tokens`, the approximate number of input tokens that would have been read from cache had the prefix matched the previous request.